**Q: Putting together slides for our platform review. Could someone give me the date and component versions for release 3.0.0 of the MCP tunnel stack in Claude Enterprise?**

Anthropic released version 3.0.0 of the Claude Enterprise MCP tunnel stack on December 15, 2026. The release had three components, each with its own name and version:

| Component | Name | Version |
| --- | --- | --- |
| Helm chart | `tunnel` | `3.0.0` |
| Proxy image | `tunnel-gateway` | `v1.0.0` |
| Tunnel client image | `tunnel-client` | `v0.4.9` |

For the slide, note that the proxy image also ran the setup component, so these three rows cover the whole release. The number 3.0.0 came from the Helm chart, and the two container images carried separate version numbers.